**Thinking and output billing**

Thinking counts as billed output in the Claude Messages API whether or not any of it is shown. When a request doesn't ask for a summary of the thinking, the block arrives with an empty `thinking` field:

```json
{"type": "thinking", "thinking": "", "signature": "EosnCkYICxIMMb3LzNrMu..."}
```

One example on `claude-opus-5-6` returned this block plus the text `C` and counted 31 output tokens. Choosing a lower effort level reduces the number used.